Defining data types for a billing tool, a backend developer named Olu needs to model how each ask for a higher spending cap was settled. The Claude API's beta Spend Limit Increase Requests resource describes this with `BetaSpendLimitIncreaseRequestResolution`, a union of two types:

```
BetaSpendLimitIncreaseRequestResolution = BetaSpendLimitIncreaseRequestDecisionResolution or BetaSpendLimitIncreaseRequestAutoApprovalResolution
```

The type says how a spend limit increase request was resolved. A request approved automatically under the organization's auto-approval setting has the `auto_approval` resolution, and every other resolution is `decision`. Olu's code therefore needs two branches, one for `BetaSpendLimitIncreaseRequestAutoApprovalResolution` and one for `BetaSpendLimitIncreaseRequestDecisionResolution`. Who approved or denied the request is a separate matter, described by `BetaSpendLimitIncreaseRequestResolvedBy`.